**Q: Can I have a spot in Slack for just me and Claude that isn't a DM? I'd like a coworker to be able to take over my follow-ups when I'm out.**

Yes. Create a Slack channel containing only you and Claude, and Claude Tag (Claude in Slack) treats it the same way as a team channel. Claude uses the channel's connections, which an admin sets. It keeps channel memory that you build, and the organization is billed rather than your seat.

The work is visible to you plus anyone you invite, so your coworker can join and pick up a thread. This arrangement suits your own questions, digests and follow-ups. A one-to-one DM differs on each point: it uses your claude.ai connectors, stays outside channel memory, bills your seat and is seen only by you.